**Can the optimizer make a few harmless edits while I'm still reading its proposal?**

*Running `/claude-api hillclimb` on my Claude-powered app. I figured it could get a head start on the prompt while I think things over.*

No. Hill-climbing, the cycle of running a fixed eval, reading failures, changing the code and rerunning, leaves every file alone until you give the plan a clear yes. Silence or "let me look later" doesn't count as one.

The plan has three pieces: a table of what will and won't change, a choice about who applies each round's change, and a short paragraph on the approach. It should arrive without your asking for it. Knowing those three things up front is what lets you trust the loop to keep running without checking on it every twenty minutes.